Error 4002 in the Zoom Video SDK for Windows is `ZoomVideoSDKErrors_Session_Audio_No_Microphone`, and the audio code just before it, 4001, is `ZoomVideoSDKErrors_Session_Audio_Error`. On the video side, 5001 maps to `ZoomVideoSDKErrors_Session_Video_Error` and 5002 to `ZoomVideoSDKErrors_Session_Video_Device_Error`. The number 7001 identifies `ZoomVideoSDKErrors_Dont_Support_Multi_Stream_Video_User`. All five are members of the `ZoomVideoSDKErrors` enum that the partner-built Zoom plugin in anthropics/knowledge-work-plugins documents for Windows.